The Primary Owner of a Claude Enterprise organization at a logistics firm switched on **Password managers** in Organization settings this morning. A new dispatcher with a freshly issued Mac reports that Claude still can't sign in to carrier portals for her.

Enabling 1Password for Claude for a Team or Enterprise organization lets eligible users see the options for connecting 1Password in Claude. It does not install anything. Each user still has to install and set up the required apps and extensions themselves.

The dispatcher needs Claude Desktop, Claude in Chrome, the 1Password desktop app, the 1Password browser extension, and a 1Password account. She can then connect through the Claude Desktop banner, the in-chat prompt, or **Settings > Connectors** (under **Customize**) by clicking "Connect" next to 1Password. The feature is in beta and works on macOS.